**I gave cma-dispatcher every verb in its namespaced Role for the claim path. Is a Role alone enough?**

Not quite. On the claim path (`-claim-mode sandbox_claim`), cma-dispatcher also needs a ClusterRoleBinding to `system:auth-delegator`.

The reason is how a sandbox pod proves its identity on that path. The pod presents a projected service-account token, and the dispatcher verifies the token with a Kubernetes TokenReview. The binding to `system:auth-delegator` provides that TokenReview access. The claim path's preflight checks test, with SubjectAccessReviews, that the dispatcher's ServiceAccount may create TokenReviews.

With `-claim-mode direct` the binding is unnecessary. There the pod presents a per-sandbox nonce from a Secret, so the dispatcher needs no TokenReview access and the preflight RBAC check drops it.